A client of the Claude Managed Agents beta should not assume that a workflow run reports "running" first, right away or only once. For agents with dynamic workflows turned on, a run idle from the start might show `workflow_run.status_idle` before anything says it is running, and the start itself can lag `workflow_run.created`. Resuming from a budget pause repeats the signal, whereas resuming after an interrupt might produce none. The event behind this signal is `workflow_run.status_running`.